**I prefer configuring services purely through the environment. Do the email settings of self-hosted Claude Managed Agents have variable names, and should I use them?**

All seven have one:

| Setting | Environment variable |
| --- | --- |
| `mail.host` | `CMA_MAIL__HOST` |
| `mail.port` | `CMA_MAIL__PORT` |
| `mail.from` | `CMA_MAIL__FROM` |
| `mail.recipients` | `CMA_MAIL__RECIPIENTS` |
| `mail.username` | `CMA_MAIL__USERNAME` |
| `mail.password` | `CMA_MAIL__PASSWORD` |
| `console.url` | `CMA_CONSOLE__URL` |

If you deploy with Docker Compose or Kubernetes, however, use just one of them. On those platforms, every email setting except the password belongs in the settings file. The password is the reverse case: it's environment only, so `CMA_MAIL__PASSWORD` is how you supply it. That means `.env` on Docker Compose and the server's Secret on Kubernetes.